**Graceful degradation with spread-out cache breakpoints**

"Graceful degradation" is Anthropic's term, in its May 13, 2026 article on computer and browser use with Claude, for what happens when prompt cache breakpoints are spread across several recent positions in a conversation. The newest breakpoint can be invalidated, for example by an image prune (removing old screenshots), a compaction (summarizing the history) or a change to tool definitions. When that happens, an earlier breakpoint can still hit, and the prefix up to it is read from cache instead of being billed at full input cost.